**A grade with no context**

*I'm new to evals. My hillclimb results page for a Claude API app, separate from `report.html`, just says "fail" for a case. What should accompany that?*

Two things belong beside any grade: what the case expects, and the grader's reasoning. Each has a limit. Drop the expected answers from the page if the app under test is able to read the flow directory, the folder where the page is written. And if the case is in the test split, the cases held out from the session proposing each round's change, its judge explanation appears only as a link to the file. It is never embedded or quoted.